**I filtered the Activity Feed on `compliance_api_accessed` for a leaked admin key. That covers everything the key did, doesn't it?**

It misses the key's Admin API calls. The Compliance API's Activity Feed files those under activity types other than `compliance_api_accessed`, so your filter hides them.

Run a second query without the `activity_types[]=compliance_api_accessed` filter. From those results, keep activities where `actor.type` is `admin_api_key_actor` and `actor.admin_api_key_id` matches the leaked Admin API key.

Watch which identifier you compare. The `admin_api_key_id` starts with a different prefix than the same key's `api_key_id`, which is the field on `api_actor` activities, so the ID from your first search isn't the one to match here.